Thirteen methods, spread over four event interfaces, is the total that the Zoom plugin's Virtual Method Implementation Guide gives for Custom UI work in Zoom Windows Meeting SDK v6.7.2.26830. The largest share, 6 methods, belongs to `ICustomizedVideoContainerEvent`. Both `ICustomizedUIMgrEvent` and `ICustomizedShareRenderEvent` contribute 3 each, and `ICustomizedImmersiveContainerEvent` adds a single method. These interfaces are required when an app uses Custom UI mode, the mode whose flag is `ENABLE_CUSTOMIZED_UI_FLAG`.